**Q: With configurable flags in the legal-clinic plugin, it's on the student to come find me, yes? Nothing holds their draft in a queue?**

That's right. Configurable flags with informal review is one of three supervision styles a professor can choose when setting up Anthropic's legal-clinic plugin. It has no formal queue mechanism, and the student is responsible for checking in.

What the plugin does is mark the output when a trigger is hit. Triggers include deadlines, sensitive topics and court filings, and the flagged output carries this notice: "CHECK WITH [PROFESSOR] BEFORE SENDING". If you want work to wait for your approval before release, the formal review queue style is the one that does that.